`risk_detection.serve` is the setting that decides whether a self-hosted Claude Managed Agents server offers risk detection, the feature that checks agent sessions and flags risky ones. By default it's on if the server can run the feature, and the value `false` turns it off. Its environment variable is `CMA_RISK_DETECTION__SERVE`, though on Docker Compose and Kubernetes you set it in the server's settings file.